**I assumed the `known_constructions.md` file in Anthropic's math-olympiad skill was a cheat sheet of answers to past competition problems. Is that what it holds?**

No. The file, a reference document of the math-olympiad skill in the GitHub repository anthropics/claude-plugins-official, is reserved for construction techniques and excludes solutions. Its opening description says it holds methodological patterns for finding optimal constructions and adds "No specific problem answers." It closes with a rule under the heading "Avoid: storing specific answers here": anyone who finds themselves writing "the answer to Problem X is Y" should delete that line. What it contains instead are general methods, such as spreading forbidden positions across residue classes or using the moment curve to get independent vectors.